Mei is writing a transcript viewer for a tutoring app and needs one function that accepts any piece of content the agent produces. She typed its argument as `Any`, so her type checker never warns her about kinds she forgot.

The Python Agent SDK has a type for this argument. `ContentBlock` is the union of all content blocks:

```python
ContentBlock = (
    TextBlock
    | ThinkingBlock
    | ToolUseBlock
    | ToolResultBlock
    | ServerToolUseBlock
    | ServerToolResultBlock
)
```

Mei annotates her function as `def render(block: ContentBlock)` and branches with `isinstance`. The union has six members, so a viewer that handles only text, thinking, tool use and tool results still needs a branch or a fallback for `ServerToolUseBlock` and `ServerToolResultBlock`.